`uploadToS3(stream, key)` is the function with which the Recording & Transcription guide in the partner-built Zoom plugin for Claude sends Zoom recordings to Amazon S3. It creates an `S3Client` from `@aws-sdk/client-s3` and an `Upload` from `@aws-sdk/lib-storage`. The params are `Bucket`, `Key`, `Body` (a stream) and `ContentType: 'video/mp4'`, and the function then awaits `upload.done()`.

```javascript
const s3 = new S3Client({ region: 'us-east-1' });

const upload = new Upload({
  client: s3,
  params: {
    Bucket: 'zoom-recordings',
    Key: key,
    Body: stream,
    ContentType: 'video/mp4'
  }
});

await upload.done();
```